An error handler at a veterinary-records software company sends every failed call in its customer onboarding flow to one inbox, labeled "ask Anthropic." Most of the entries are 429s and 503s, with an occasional 400.

The company offers Enterprise Frontier Safeguards (EFS) to its customers on Claude Platform, so it makes two kinds of request: one for the eligibility list, and one that marks a customer as eligible. A 400, 429, or 503 on either request is handled by following Anthropic's documented procedure for downloading the list with the API or for marking each eligible end customer. A 404 when downloading the list's file is handled the same way.

Two other errors have different fixes. A 404 on the request for the newest list version calls for checking the credential, the approval and the accepted EFS terms. A 403 on a mark goes to the account team, unless customers apply to Anthropic directly.